**Q: Code review flagged my Python call because I never set `anthropic_version` to `vertex-2023-10-16` and I left `model` in the arguments. It uses `AnthropicVertex`. Does the reviewer have a point?**

**A:** Those rules apply to cURL requests, so your SDK code is fine. On Claude Models on Google Cloud (Google managed), a cURL request omits `model` from the body and carries `anthropic_version` in the body. The Anthropic SDK takes care of both. It moves your `model` value into the endpoint URL, and it fills in `anthropic_version` with the API version that it uses with the Claude API.

```python
client = AnthropicVertex(project_id="MY_PROJECT_ID", region="global")
message = client.messages.create(
    model="claude-opus-5-6",
    max_tokens=1024,
    messages=[{"role": "user", "content": "Hey Claude!"}],
)
```

Claude Opus 5.6 needs a project with data sharing turned on or zero data retention approved for that model, or requests return a 403 error.